**The Stop button for personal connector tasks in Claude Tag**

**Stop** ends a Claude Tag task that is using your personal connectors, the tools you added to your own claude.ai account, in Slack. The button sits in the task's thread, under the message where Claude says it's going to use your connectors. Select it there to halt the task. Only you can see the **Stop** button.